An interlibrary-loan assistant rebuilds Claude's messages with a filter that keeps three block types: `text`, `tool_use` and `thinking`. Most loan searches work, but now and then the Claude API answers a tool result with a 400 error.

The filter misses a block type. A Claude response can hold two kinds of thinking blocks, `thinking` and `redacted_thinking`, and both must go back when the code returns a tool result. Keeping `thinking` while dropping `redacted_thinking` leaves the turn incomplete, which can return a 400 error. The turn is the whole tool loop up to Claude's full response, and Claude needs the reasoning that led to the call in order to continue it.

The fix is to remove the filter and send the assistant message whole, with every block of both kinds in its original order. The tool runner is an alternative, since it sends the blocks back automatically.